**Making a proxy's per-user limit hold behind the Claude apps gateway**

A per-user budget or rate limit enforced at your own proxy holds only if its `429` reaches the developer rather than triggering failover to the next upstream. From v2.1.267 on the gateway server, the Claude apps gateway returns such a `429` unchanged; earlier versions failed over on every `429`. The request must have carried the developer's email. When the identity provider's token has none, the `429` is treated as upstream capacity and failover happens. Other responses from the proxy keep the normal failover rules. The behavior applies to upstreams with `forward_user_identity: true`.